`"type": "document"` marks the content block that holds a plain text document in the Claude Messages API. Its `source` has type `text`, media type `text/plain` and the text in `data`. Next to `source` sit `title`, `context` and `citations`, which turns on references to supporting passages. A text block with the question shares the user message's content list. In Python:

```python
content = [
    {
        "type": "document",
        "source": {
            "type": "text",
            "media_type": "text/plain",
            "data": "The grass is green. The sky is blue.",
        },
        "title": "My Document",
        "context": "This is a trustworthy document.",
        "citations": {"enabled": True},
    },
    {"type": "text", "text": "What color is the grass and sky?"},
]
```